A logistics software vendor has a dispatch agent that reasons and calls routing tools. Its customers run on different clouds, and the team asks whether the design is production-ready everywhere it sells.

Thinking with tool use, where Claude reasons inside a loop of tool calls and results, is a stable feature. Its status is stable on each of these platforms:

- Claude API
- Amazon Bedrock
- Amazon Bedrock (bedrock-runtime)
- Claude Platform on AWS
- Claude Models on Google Cloud (Anthropic managed)
- Claude Models on Google Cloud (Google managed)
- Microsoft Foundry

The vendor can plan the same design for AWS, Google Cloud and Microsoft customers, using a supported model such as `claude-sonnet-5-6` or `claude-opus-5-6`. The feature is also eligible for zero data retention (ZDR), with restrictions that apply to Covered Models.